**The original system prompt and tools after a detour**

The original system prompt and tools have to come back once a conversation returns from a Claude model that rejects `role: "system"` messages, such as Claude Opus 4.7, to one that accepts them. Send them together with the full stored history, system messages included. Anything less can fail the prefix check, which verifies that `system`, `tools`, and the messages before a thinking block haven't changed, and the request can then get a 400 error.